A quick way to sort a Claude Haiku 4.5 integration before migrating is to ask of each part whether it is expressed in tokens. Parts that are, such as a prompt-size measurement or a token budget, will change on Claude Haiku 5.5. Parts that describe the layout of a Claude API request or response are not altered by this particular change. The change in question is the newer tokenizer, which Claude Haiku 5.5 shares with Claude 4.7 and later models and which counts about 30 percent more tokens for identical text, depending on content.